**I manage Microsoft 365 for our company. What's the process for pushing Claude for Excel out to the finance team?**

Organization admins deploy it from the Microsoft 365 Admin Center (https://admin.microsoft.com):

1. Go to Settings, Org Settings, User owned apps and services, and turn on "Let users access the Office Store".
2. Open Settings, Integrated apps, Add-ins.
3. Search Microsoft AppSource for "Claude for Microsoft 365".
4. Assign the add-in to the whole organization or to specific users or groups, such as your finance team.

Two cases differ. Deployment fails if your admin role was activated through Microsoft Entra Privileged Identity Management (PIM), so use an account with the role permanently active. If Office Store access stays disabled, deploy with the custom manifest XML file instead.